**`AnthropicBedrock()` defaults to `us-east-1` if you don't give it a region, right? Mine now throws `ValueError` before I've made a single request.**

That default belonged to 0.x of the `anthropic` Python SDK, where the Bedrock client issued a warning and fell back to `us-east-1`. In 1.x the fallback is gone. `AnthropicBedrock()` and its async counterpart `AsyncAnthropicBedrock()` raise `ValueError` at construction if no AWS region is configured, which is why you see the error before any request.

Give the client a region by passing `aws_region=`, by setting `AWS_REGION` or `AWS_DEFAULT_REGION`, or through the region configured for your boto3 session or `aws_profile`. Choose the region that you really intend to use.